A developer who organizes a lunchtime video series for his colleagues needs a recorded talk on keeping AI-generated tooling under control, preferably from a senior engineering leader. He also has to write a two-line blurb naming the speaker and the topic.

One fit is the Code with Claude session from San Francisco on how Datadog built a universal machine tool for Claude Code. The speaker is Sesh Nalla, VP of Engineering, who shares how Datadog built Temper. A recording is offered on the session's page on claude.com.

For the blurb, he can draw on the session description. It presents Temper as a constrained framework that produces secure, reusable tools that compound across sessions and teams. It also gives the reason Datadog needed it: the verification, debugging and orchestration tools that came out of increasingly ambitious AI coding sessions had sprawled into unmaintainable one-offs.